A support-team toolsmith has a valid Zoom access token, yet his program hears nothing when meetings happen. He wonders whether he missed a setting on the Zoom side or typed the wrong address.

Both possibilities appear in the WebSockets runbook of the Zoom plugin for Claude, as its second and third checks. An event subscription is the configuration that says which events Zoom should deliver. According to the runbook, it must be created with the WebSockets delivery type, and the required event types must be both selected and saved.

On the client side, the runbook says to use the exact WebSocket URL from the Zoom subscription config and to attach the access token as the protocol or headers require. A wrong URL can leave the connection refused or closed, while wrong event selection can leave it connected but silent.